**When a member enrolled and whether they hold a Claude Academy badge**

To tell whether a member holds the badge for a Claude Academy course, test one field for null. Null means no badge, and an RFC 3339 timestamp gives the moment the badge was issued; the field is `badge_issued_at`. The time of the member's first enrollment, in the same format, is in `created_at`. Both belong to the `BetaAcademyEnrollment` objects returned by `GET /v1/organizations/academy/enrollments`, the Claude API's beta List Academy Enrollments endpoint. It requires a Claude Enterprise organization without HIPAA readiness enabled and does not serve Claude Platform (Claude Console) organizations.

```json
"badge_issued_at": null
```